Answering simple tasks quickly while taking time to think through harder problems is what reasoning support means for a Claude model. An application that receives a mix of easy and complex requests can get both behaviors from Claude Opus, the family designed for sophisticated reasoning and planning. Its costs are higher and its latency is moderate, which is the trade-off for its intelligence.